**Decision guide: where to take the next question after Claude Opus 5.5 models your financial plan**

Once Claude Opus 5.5 has analyzed a financial plan, there are four ways to keep going. The right one depends on the question.

**You want to see what a strategy does to the odds.** Use the interactive scenario explorer that Opus 5.5 builds with the model. Toggle strategies on and off and watch the probability distribution of outcomes shift. Returns, inflation and spending assumptions are adjustable there too.

**You want to keep working with the numbers in a spreadsheet.** Download the spreadsheet that Opus 5.5 produces and open it in Claude for Excel. It can hold adjustable inputs, Monte Carlo (simulated outcome) results, a Roth conversion schedule, a withdrawal sequence and year-by-year tax projections. In Claude for Excel you can change an assumption, test a new scenario or extend the projections with no rebuild from scratch, for example by asking what a 5% inflation year in 2029 does to the withdrawal sequence.

**A life event could upset the plan.** Describe it in a follow-up prompt, such as losing a job at 57 and finding work at only $120K. Opus 5.5 runs the whole analysis again and traces the ripple through income, taxes, withdrawal sequences and long-term success rate, without simplifying away the interactions.

**You suspect you're missing something.** Ask, "What would a financial planner flag about this plan that I haven't asked about?" Opus 5.5 surfaces points you didn't think to raise. A tax bracket transition might open a narrow window for Roth conversions, or a different withdrawal order might save money over decades.

Whichever route you choose, the results reflect only the inputs you gave. Review strategies with a fee-only financial planner or CPA before making changes.